Lena's proposal to the Model Context Protocol (MCP) Server Card Working Group was moved down the agenda, and she wants to know who made that call and who will judge the technical design itself.

Decision rights in the group are split. The WG Leads act autonomously on meeting logistics and scheduling and on proposal prioritization within the group, so the agenda change was theirs to make. They also handle triage and closure of in-scope SEPs (MCP's specification proposals) on their own, but for that they must document their rationale. Technical design within scope is different: it is decided by WG consensus, not by the Leads alone. If Lena later wants to join as a WG Member, that approval rests with WG Member sponsors.